**`previous_owner_id` on a Claude Security ownership transfer**

`previous_owner_id` is an optional field on the `claude_security_scan_project_ownership_transferred` activity, which the Claude Compliance API returns from `GET /v1/compliance/activities` when a Claude Security scan project gets a new owner. The field gives the person who owned the scan project before the transfer, as an ID such as "user_...". It is absent when the scan project had no owner before the transfer.